**Q: My Datadog queries come back without an error, but the results look like they cover the wrong period. I've been passing the same timestamp variable to everything. Could that be it?**

It could. Timestamp units differ by endpoint, and the Datadog API reference in the `datadog-api` skill of Anthropic's claude-tag-plugins repository calls mixing them up "the most common silent-wrong-result bug." Its rules are these:

- v1 endpoints generally want Unix seconds.
- v2 filter objects accept relative values such as `now` or `now-1h`, ISO-8601 strings, or Unix milliseconds.
- The body of `/api/v2/query/timeseries` wants milliseconds.

As an example, `from` and `to` are seconds on `GET /api/v1/query` and milliseconds on `POST /api/v2/query/timeseries`, so one numeric value cannot serve both calls.